# Reference card: two stop reasons that involve limits

Two `stop_reason` values on the Claude Platform signal that a limit was reached. They call for different handling.

| | `budget_reached` | `max_tokens` |
| --- | --- | --- |
| Applies to | One Claude Managed Agents session | One response |
| Limit | Session budget | `max_tokens` |
| State | Paused | Cut off |
| Action | Raise the budget to resume | Record a failure |

**`budget_reached`.** The session's list cost has arrived at its dollar cap or gone a fraction past it, so expect spend that may sit just above the cap. This is a hard stop. When raising the budget, remember that the amount is in cents: "500" means $5. In a deployment, each new session receives the same budget.

**`max_tokens`.** The response ran into its length cap. Retrying seldom pays, because most capped attempts hit the same cap again, and a retry with more room comes on top of an attempt already billed. An empty response is a possible form of this failure. Thinking tokens count toward the cap and many Claude models think by default, so even a request for a single word can stop before producing text if the cap left no space for thinking.

This Python helper maps the value, passed in as a string, to a next step:

```python
def next_step(stop_reason: str) -> str:
    if stop_reason == "budget_reached":
        return "paused: raise the session budget to resume"
    if stop_reason == "max_tokens":
        return "failed: fix the cap instead of retrying"
    return "no limit reached"
```